Microsoft Foundry (hosted on Azure) offers Claude's web fetch tool, which retrieves webpages and PDF documents, through the Messages API on all models. One version is supported: the basic `web_fetch_20250910`. Three features of newer versions are therefore missing on these deployments: dynamic filtering (Claude running code to trim fetched content before it reaches the context window), response inclusion control for agentic workflows, and cache bypass.

```json
{"type": "web_fetch_20250910", "name": "web_fetch"}
```